**Q: In the queued version of the Zoom plugin's recording pipeline, I take it the webhook creates a single job for the whole meeting?**

It creates one job per recording file, not one per meeting. In the Recording Download Pipeline guide of the partner-built Zoom plugin (anthropics/knowledge-work-plugins), the `/webhook` handler checks for a `recording.completed` event and reads `uuid`, `recording_files` and `topic` from `payload.object`. It loops over `recording_files`, adds a job for each file to `recordingQueue`, a Bull queue, and then answers with HTTP 200.

```javascript
app.post('/webhook', async (req, res) => {
  if (req.body.event === 'recording.completed') {
    const { uuid, recording_files, topic } = req.body.payload.object;

    for (const file of recording_files) {
      await recordingQueue.add(
        { file, meetingUuid: uuid, topic },
        { attempts: 3, backoff: { type: 'exponential', delay: 5000 }}
      );
    }
  }
  res.status(200).send();
});
```